"It saved fine last week, so why does starting a session fail now?" asks a developer working on a subtitle-translation service. The lead agent and its two translator helpers run on Claude Managed Agents (beta), and all three share one inference geography pin. Today's change was a per-session `model` override that carries a different `model.inference_geo`, and `sessions.create()` returns a 400.

The error is the roster-uniformity check. The coordinator (the lead agent) and every member of its roster (the agents it delegates to) must have the same `model.inference_geo` value, or all leave it unset. A mismatch is a 400 validation error at two moments: when the coordinator agent is saved, and when a session-create `model` override changes any of the pins.

Overrides reach the coordinator and its `self` copies, while roster agents referenced by ID keep their own configuration. The override therefore has to leave all the pins matching.